**Troubleshooting: the captures look clean, but production still loses reasoning**

*Applies to the Claude API on models with preserved thinking, including Claude Fable 5.2 and Claude Haiku 5.5.*

**Symptom.** Production conversations lose their `thinking` blocks or fail the preserved-thinking check, which requires the replayed system prompt, tools and earlier messages to match what each block's `signature` recorded. Yet a diff of consecutive captured requests reveals no edit.

**Possible cause 1: the capture sits upstream of a rewrite.** If traffic crosses a gateway, proxy or model router, that component can alter the history, the tools or the system prompt after your code hands the request over. Record again at the point where requests exit that layer.

**Possible cause 2: the sample skips the paths that edit history.** Short, uneventful chats may never reach the code responsible. Add a conversation long enough to hit truncation or compaction, one where a tool or plugin joins mid-session, and one picked up again from storage or following a restart, for each of these that your product supports.

**Possible cause 3: the recording is incomplete.** A usable capture has all requests of the conversation, in send order, in their on-the-wire JSON form. The assistant turns must be present with `thinking` blocks and `signature` values exactly as the API gave them. When the later request of a pair replays no thinking block, that pair says nothing about preserved thinking.

**Possible cause 4: someone redacted the files.** Scrubbing changes the bytes, and bytes are what the check compares, so measurements from a scrubbed capture are not valid. Capture again without redaction, keeping the conversation as the end users had it.